The RS256 switch for a Sign in with Claude (beta) app isn't instant: it takes effect within 2 minutes. Until it does, Anthropic might sign any given ID token with ES256 or with RS256. An app should accept both algorithms through that window if it can. A library limited to a single algorithm might reject a sign-in before the switch has taken effect.